# Design note: safeguards around bypass permissions mode in Claude Desktop on 3P

This note covers what an administrator can rely on after setting `skipApprovalsEnabled` to `true`, which lets users run Claude-tab tasks in **Skip all approvals** (bypass permissions mode) on Claude Desktop 20.3155.0 or later. The mode has no safety classifier and can put organization data at risk.

**Prompts that remain.** Actions that reach outside the task still need the user's approval: adding another folder, deleting files in a folder, saving a skill, and creating, changing, running, or deleting a scheduled task. Web access keeps prompts for certain sites in the built-in browser and for sites Anthropic rates as high-risk in Claude in Chrome. On versions before 20.24353.0, other sites in Claude in Chrome can prompt too.

**Policy verification.** A managed MCP server's `toolPolicy` should be checked before rollout. With the server connected, the diagnostic report in 18.19841.0 or later lists policy names that match none of its tools, though it skips entries whose `transport` is `policy-only`. Values fail closed: anything besides `"allow"`, `"ask"`, or `"blocked"` is treated as `"blocked"` and raises a configuration error. Replace any `"ask-session"` with `"ask"`.

**Overrides.** The mode is off, whatever `skipApprovalsEnabled` says, when `disableBypassPermissionsMode` is `true`, when Claude Code managed settings on the device set `permissions.disableBypassPermissionsMode` to `"disable"`, or when a HIPAA-ready organization uses the Enterprise Admin Console.

**Rollback.** To end the mode in tasks that are already open, change `skipApprovalsEnabled` to `false`. Do this instead of removing the key from the configuration.